A music-licensing company is adding safeguards to its internal Claude catalog-matching tool. One engineer argues that skipping the company's own encryption key avoids all lasting side effects. A colleague isn't convinced.

The colleague has a point. In Enterprise Frontier Safeguards (EFS), which is in beta on Claude Platform, two separate steps can permanently turn on Access Transparency, which records Anthropic personnel access to the data it covers. Attaching a customer-managed key is one, and using customer-owned storage is the other. Of the three steps (getting access, attaching a key, using customer-owned storage), only the key is optional, so leaving it out doesn't remove that possibility.

The key does carry consequences of its own: attaching it is permanent, and it turns off some features. The team reviews what changes with a key before deciding whether to attach one.